**Q: One turn went to Claude Opus 4.7, so I folded my system messages into the top-level prompt. I kept that merged prompt afterward and now I get 400s on my main model. Why?**

The merged version was meant for that one request. On models with preserved thinking, a thinking block is tied to what came before it: `system`, `tools`, and every earlier message. The prefix check verifies that none of those changed. Keeping the rewritten prompt, or leaving the `role: "system"` messages out, can fail that check and return a 400 error.

When you go back to a model that accepts system messages, send the full stored history again, system messages included, with the original system prompt and the original tools.